**Telling inputs, formulas and links apart in a financial model**

A key assumption or a cell meant for the user to complete gets a yellow fill, `255,255,0`. A link to a different file is red, `255,0,0`, while a link to another sheet is green, `0,128,0`. Formulas stay black, and hardcoded inputs and scenario levers use blue text, `0,0,255`. This is the default color convention that Anthropic's xlsx skill sets for financial models, and it gives way to the user's instructions or to whatever an existing file already does.